A recipe app written in Java asks Claude for ingredient lists as JSON. Occasionally the reply fails to convert into the app's recipe class, and the developer is about to add code that captures the raw reply so she can see what went wrong.

She doesn't need it. With structured outputs, the Claude Platform feature for JSON that follows a schema, the Claude Java SDK converts the response into an instance of your class. When that conversion raises an error, the error message includes the JSON response to help with diagnosis. Reading the message shows her the content that failed.

The same behavior matters for logging, since writing out the error message also writes out the response. If a JSON response might contain sensitive information, avoid logging it directly, or redact the sensitive details from the error message first.